Fatima, an office manager at a dental practice, spots an outdated street address on last month's bill for Claude Ultra, purchased on the web. She starts drafting a message asking Anthropic to send a corrected copy.

The request can't be granted. Once an invoice for a Claude Pro, Max, or Ultra plan has been issued, Anthropic can't edit, correct, or reissue it. The details on it stay as they were on the day of issue.

What Fatima can fix is the next one. She opens Settings > Billing (claude.ai/settings/billing) and updates the billing details there. The address on an invoice comes from the payment method, so that is what she updates. Changes to billing details apply to future invoices only, which means the correct address will first appear on the practice's next invoice.